**How Claude for Healthcare grows**

Claude for Healthcare gains new components as they pass internal evals (evaluations), according to the plugin's README in Anthropic's anthropics/healthcare GitHub repository. The README named three items as coming next: appeal letters, coding validation and denial-backlog triage. They were presented as upcoming additions and did not appear among the skills the README listed as already included. The plugin as a whole is marked experimental and under active development.